Organizations that are putting AI to work, whether to speed up how they operate or to create new products and services, depend on people who have the skills to make that happen. Anthropic offers a program where such organizations put forward their strongest people for deep, practical training with Claude. That program is called Claude Frontier Academy.